Prompt caching, which reuses previously processed prompt content across requests, was applied throughout Smartsheet's Claude API integration. Smartsheet reported that it reduced operational costs by 60% and improved response latency by 20%. The cache hit rate, the share of requests served with cached content, reached 70% overall and 90% on follow-up queries. These are Smartsheet's own results for its integration.